**Four qualities of successful agents**

The Claude Academy course "Claude with Amazon Bedrock" identifies four qualities shared by successful agents, meaning systems in which Claude calls tools repeatedly to complete a task. The list comes from studying Claude Code and Computer Use. The qualities are focused tool sets running in loops, context gathered from the environment, high-value tasks with low error costs, and continuous evaluation.